The revenue-by-product table in Anthropic's initiating-coverage skill (equity-research plugin, financial-services repository) repeats one block of rows for every product category. The block lists the sub-products, the category total, the share of total revenue and year-over-year (YoY) growth. Rows for services and other revenue follow, and the totals come last. The row labels, with year columns omitted, are:

```
Product Category A
  Sub-product A1
  Sub-product A2
  Sub-product A3
  Category A Total
  % of Total Rev
  YoY Growth %

Services Revenue
Other Revenue

TOTAL REVENUE
Total Revenue Growth %
```